**Where to put a visible token in a crate's README**

Since crates.io discards HTML comments, a Rust author publishing to the MCP Registry (currently in preview) needs a place in the README where the ownership token appears as readable text. It must contain the same server name as `server.json`, such as `io.github.username/widget-mcp`. The recommended spot and shape is one list item under the README's Links section, holding the `mcp-name:` string:

```markdown
- MCP Registry name: `mcp-name: io.github.username/widget-mcp`
```